**Decision guide: does my project's toolchain fit a Claude Managed Agents cloud sandbox?**

Claude Managed Agents (beta) can run an agent in a cloud sandbox, an isolated Linux container that Anthropic manages and pre-loads with ready-to-use software, or in a self-hosted sandbox on your infrastructure, which has only what your worker supplies. Compare your project with the `cloud` inventory below.

**Is the language there?**

| Project | Installed | Tooling |
| --- | --- | --- |
| Go | 1.27 | Go modules |
| Rust | Stable toolchain through rustup | Cargo |
| Java | OpenJDK 21 | Maven, Gradle |
| PHP | 8.3 | Composer |
| C/C++ | GCC 13 and Clang | make, CMake, Ninja |
| Ruby | 3.1, 3.2, 3.3 | Bundler, RubyGems |

For Ruby, `ruby` gives 3.3. A project pinned to 3.1 or 3.2 still fits, because sourcing that version's `use-ruby-*` script, found on `PATH`, switches the current shell. Python and Node.js are installed too.

**Does the work fit the machine?** The container runs Ubuntu 24.04 LTS on x86_64 (amd64), with up to 8 GB of memory and up to 10 GB of disk. Each environment sets its network to `unrestricted` or `limited`.

**Does the build depend on containers?** `docker` is included with limited availability, so test a Docker-based build before depending on it. The other command-line tools carry no such qualifier: `git`, `curl`, `wget`, `jq`, `yq`, `tar`, `zip`, `unzip`, `tmux`, `make`, `cmake`, `ripgrep` (`rg`), `sed`, `awk`, `grep`, `vim`, `nano`, `diff` and `patch`.